**`display`, `display_` and `Display` across the Claude SDKs**

`display` is the field of the `thinking` setting that, set to `"updates"` under adaptive thinking (with the `thinking-display-updates-2026-08-18` beta), returns summaries of Claude Sonnet 5.5's progress notes. Its spelling changes by SDK language:

| API name | Ruby | C# | Go |
|---|---|---|---|
| `display` | `display_` | `Display` | `Display` |

The C# and Go SDKs also capitalize two related names, writing `thinking` as `Thinking` and `tools` as `Tools`.